**So I sent a map schema with the Claude Go SDK and got a message back, great. What I actually want is a populated struct, though. How do I get from one to the other?**

Unmarshal the text block. With structured outputs, Claude's response follows the JSON schema in your request, and the JSON arrives as text content in the message that `client.Messages.New` returns. Define a struct whose `json` tags match the schema's property names. Then range over `message.Content`, type-switch on `block.AsAny()`, and in the `anthropic.TextBlock` case pass the block's `Text` to `json.Unmarshal`. This struct matches a schema with `name`, `email`, `plan_interest` and `demo_requested`:

```go
type ContactInfo struct {
	Name          string `json:"name"`
	Email         string `json:"email"`
	PlanInterest  string `json:"plan_interest"`
	DemoRequested bool   `json:"demo_requested"`
}
```

```go
for _, block := range message.Content {
	switch variant := block.AsAny().(type) {
	case anthropic.TextBlock:
		var contact ContactInfo
		json.Unmarshal([]byte(variant.Text), &contact)
		fmt.Printf("%#v\n", contact)
	}
}
```